An operations lead whose company was spinning out a division asked her admin to "just move those people into their own Claude space" by Friday. The admin explained why that wouldn't be quick. In Claude Enterprise, nothing crosses the organization boundary, which surrounds members, groups, settings, and data, so splitting or merging organizations requires a full rebuild. Turning one organization into two means standing up a second organization, sorting out domain verification across both, and re-provisioning the members who move. Merging two organizations into one hits the same wall from the opposite side. Either change disrupts the people affected, so a company should weigh that cost before committing to it.